**Q: `setup_template_version` is null on the record I just created for our Cloud Storage bucket, and I picked the wrong region too. Can I edit it in place?**

The null is expected. A newly registered Google Cloud External Storage, Anthropic's record of your bucket for customer-owned storage in Enterprise Frontier Safeguards (beta), includes these fields in the Admin API response:

```json
{
  "type": "external_storage",
  "status": {
    "type": "pending_configuration"
  },
  "setup_template_version": null
}
```

The region is fixed by starting over rather than by editing. It lives in `provider_config`, along with the bucket name and project number. To change one of those fields before any workspace uses the bucket, delete the External Storage, then register the bucket again with the value you want.